"Required," as the word is used in the connector map of Anthropic's Small Business plugin, has a narrow meaning. It marks a connector (a link to an outside tool, such as a ledger or a mailbox) that a skill needs for its connected path only. It does not mean the skill is unusable without it. The map states that every skill works with zero connectors and that the fallback listed for each skill is always available.